No data should be pulled for a month-end close until the month itself has been confirmed with the user. Claude is to ask which month is being closed and, when the user leaves it unspecified, to fall back on the prior calendar month. That is how the workflow opens in month-end-prep, the reconciliation skill of Anthropic's small-business plugin, where this instruction is Step 1.